**Choosing a Claude Agent SDK demo by its shape**

When a planned application resembles something that already exists as a demo, cloning that demo gives a developer a complete Claude Agent SDK project to explore. A person building something like an email client would clone the email client demo, and a person planning research split across several agents would clone the multi-agent research system. These applications are demos intended for local development. They are published in the GitHub repository `claude-agent-sdk-demos`.